**`tasks/get` and `tasks/result` across request types (SEP-1686)**

`tasks/get` and `tasks/result` are the task management methods that SEP-1686, a Model Context Protocol (MCP) proposal created 2025-10-20, applies uniformly to all request types. `tasks/get` reports a task's status and `tasks/result` retrieves its result. Because this single set of methods covers every request type, the protocol needs no separate async patterns for tools, resources and prompts. The proposal credits the uniformity with reducing cognitive load for implementers. It is kept as a historical record of the experimental tasks feature in the `2025-11-25` specification.